**Where administrators change product behavior in Claude for Government**

To control how Claude products behave for an agency's members in Claude for Government, a tenant administrator or an organization owner opens the admin portal, picks a category in the sidebar, and finds the setting there. Unless a note on a setting says otherwise, values can be entered for the tenant and also for an organization. A member running a product version earlier than a setting's stated minimum is unaffected by it, because that version ignores it. The screen that holds these settings is called **Config**.